`supplier-escape-to-alternate-source`, the Claude for Manufacturing skill that builds a request for quote for an alternate supplier, tells Claude to check the freshness of the usage and demand exports before quoting a volume to a supplier. Claude also states the window each figure came from. The skill's reason is that a stale export understates demand, and a supplier priced against the wrong annual volume returns a bid nobody can use.